Claims of "instant replies" in a car-dealership messaging product push its developer to make Claude Fable 5.2 write faster. The product runs on Claude in Microsoft Foundry (hosted on Anthropic), and a colleague suggests adding a per-request speed switch to the existing call.

Fast mode provides the gain, up to 2.5x higher output tokens per second at premium pricing, but Microsoft Foundry does not use the request switch. On Foundry, fast mode has its own model IDs, which end in `-fast`, and the deployment sets the speed. The ID for Claude Fable 5.2 is `claude-fable-5-2-fast`.

The developer sends Messages API requests to a deployment of that fast mode model and leaves out the `speed` parameter. To fall back to standard speed after a rate limit error, the product retries on a deployment of the standard model instead.